**We picked our Claude model a long while ago and it works. A newer one wouldn't help with cost, would it?**

It can. Moving up to the current model in the same tier is one of the cost levers, so a Claude API cost review should note whether your model is a generation or two behind.

The review should also ask whether the model and the `effort` setting were ever swept against an eval, meaning tried at several values and scored on your own test cases. If neither was, record that in the profile. Judge any candidate by cost per completed task, because a model with a higher sticker price can be cheaper if it finishes in fewer turns.